The `session` argument of `mcp.NewBetaTool(mcpTool, session)` is the connection to an MCP (Model Context Protocol) server, and it has a lifetime rule in the Claude API's Go SDK: it stays open until the beta tool runner, which automates the tool use loop, has finished. Deferring the close immediately after a successful connection meets this rule when the runner completes inside the same function.

```go
session, err := mcpClient.Connect(ctx, &mcpsdk.CommandTransport{Command: exec.Command("mcp-server")}, nil)
if err != nil { log.Fatal(err) }
defer session.Close() // keep it open until the runner is done
```